Proper type annotations, avoiding 'any', and correct generic usage are the three checks named in a model request for an agent that reviews pull requests for type safety issues in TypeScript. That request serves as the specific half of a contrast. The vague half is the sentence "I need an agent that helps with code". The pair demonstrates how to word a request when asking Claude to generate an agent, and it comes from the AI-Assisted Agent Generation Template in plugin-dev, a plugin in anthropics/claude-plugins-official.